The Endgame plugin for Claude bundles one connector with seven skills. The connector is also called Endgame, and it connects to app.endgame.io. The skills are account-brief, call-review, customer-evidence, meeting-follow-up, meeting-prep, pipeline-review and stakeholder-map. The plugin's marketplace listing gives each skill its own description, stating what the skill does and which user requests it is meant for.